**`CLAUDE_AGENT_SDK_DISABLE_BUILTIN_AGENTS`**

`CLAUDE_AGENT_SDK_DISABLE_BUILTIN_AGENTS` is an environment variable for Claude Code's non-interactive mode and the Agent SDK. Setting it to `1` removes all built-in subagent types, such as Explore, Plan, and general-purpose, so that you supply only your own.

```text
CLAUDE_AGENT_SDK_DISABLE_BUILTIN_AGENTS=1
```

When a session has no `general-purpose` subagent to fall back on, an Agent tool call that omits `subagent_type` fails with `subagent_type is required`.